**A teammate told me scheduled deployments for Claude agents only work on the first-party Claude API. We're on Google Cloud, so are we out of luck?**

Your teammate's information is too narrow. Scheduled deployments, the Claude Managed Agents feature that lets an agent start sessions on a recurring cron schedule, are offered on three platforms:

- Claude API
- Claude Platform on AWS
- Claude Models on Google Cloud (Anthropic managed)

For Google Cloud, the listed offering is specifically the Anthropic managed one. The feature has beta status on all three platforms, and the beta header for it is `managed-agents-2026-04-01`.